Async tools are a feature of Claude Managed Agents (beta) that let the agent keep working and respond to messages while its tool calls run. They are turned on for a session through the `async_tools` setting at creation. Enabling them also changes how the developer's client answers tool calls, so that part of the client needs to be reviewed before the feature is switched on.